**I keep reading about Projects, MCP, Skills and subagents separately. What does it look like when they all work on a single request?**

Anthropic's March 5, 2026 guide "Skills explained" walks through a research agent that is asked: "Analyze how our top three competitors are positioning their new AI features and identify gaps we can exploit". Five building blocks take part. Project context supplies the uploaded research documents and project instructions. Connections through MCP, the Model Context Protocol that links Claude to external systems, search Google Drive for recent competitor briefs and pull GitHub data. The competitive-analysis Skill provides the analytical framework. In Claude Code, subagents execute: market-researcher gathers industry data while technical-analyst reviews technical implementations. Prompts then refine the work conversationally, for example "Focus especially on enterprise customers in healthcare".